**Confirming that the You should know mod is checking**

When the You should know mod in Claude Code shows no notes, you may want evidence that it is still making checks. Claude Code v2.1.287 or later can list the mod's three most recent checks from the session, one line each, above the prompt. That display is switched on by giving `CLAUDE_CODE_YOU_SHOULD_KNOW_DEBUG` the value `1` before you start a session:

```bash
export CLAUDE_CODE_YOU_SHOULD_KNOW_DEBUG=1
```